**I'm designing an ops dashboard for Claude Managed Agents. Can it be push-driven?**

*It tracks environments and memory stores. I was about to write a cron job that re-fetches everything each minute, which feels wasteful.*

For lifecycle changes to those two resources, webhooks can do the job. A webhook is a notification that the platform sends to you when an event happens. On July 22, 2026, Claude Managed Agents webhooks were extended with seven lifecycle event types: four named `environment.*` and three named `memory_store.*`. Subscribe to those families and update the dashboard when an event arrives, and you can react to environment and memory store lifecycle changes without polling. The supported event types reference lists them under its Environment events and Memory store events tabs.